**Handoff brief: a shared image-preparation service in front of the Claude API**

You are inheriting a service that prepares visual input for every team that needs pixel coordinates from Claude. One rule drives it: an image within the called model's long-edge and visual-token limits is processed at its own size and coordinates match it, while a larger one is downscaled and its coordinates must be converted back. The limits are 2576 px and 4784 tokens for Claude 4.7 and later, 1568 and 1568 for other models.

**Sizing core.** The service is not written in Python, but it mirrors this Python reference:

```python
import math

def resized_size(width, height, max_edge, max_tokens):
    def fits(w, h):
        return (math.ceil(w / 28) * 28 <= max_edge and math.ceil(h / 28) * 28 <= max_edge
                and math.ceil(w / 28) * math.ceil(h / 28) <= max_tokens)
    if fits(width, height):
        return width, height
    if height > width:
        h, w = resized_size(height, width, max_edge, max_tokens)
        return w, h
    aspect = width / height
    lo, hi = 1, width
    while lo + 1 < hi:
        mid = (lo + hi) // 2
        if fits(mid, max(round(mid / aspect), 1)):
            lo = mid
        else:
            hi = mid
    return lo, max(round(lo / aspect), 1)
```

Tall images recurse with the sides swapped, and all others binary-search the width. Keep half-to-even rounding in the port, since Python's `round()` and the API both use it.

**Per-input handling.**

- *Ordinary images:* tag the image block with `"transformations": {"oversized_image": "error"}`. A sizing bug then produces a 400 naming the size that fits, where the default is a silent resize.
- *Agent screenshots:* always resize, then scale coordinates back to the screen. `computer_toolset_20260801` and `browser_toolset_20260801` reject an over-limit `tool_result` screenshot, while earlier computer tool versions downscale it.
- *PDFs:* rasterize pages to images in the service. Server-side rasterization uses sizes outside our control, so coordinates could not be reliably mapped to the page.